**First time doing this: where does the database password for self-hosted Claude Managed Agents come from, and where do I keep it during a Kubernetes install?**

You generate it. Put it in a temporary `secrets.env` file next to a placeholder for your Claude API key:

```bash
cat > secrets.env <<EOF
PG_PASSWORD=$(openssl rand -hex 32)
UPSTREAM_KEY=sk-ant-...
EOF
chmod 600 secrets.env
```

Edit the file to swap `sk-ant-...` for your real key. Next, connect to PostgreSQL as an administrator (with `psql`, for example) and run the following, using the `PG_PASSWORD` value in place of `...`:

```sql
CREATE ROLE cma_server LOGIN PASSWORD '...';
GRANT cma_server TO CURRENT_USER;
CREATE DATABASE cma_server OWNER cma_server;
```

Once the server's Kubernetes Secrets exist, delete `secrets.env`. From then on, the `cma-server-db` Secret holds the database password.